`.claude/approvals.yml` is a policy file for Claude Approvals, the Claude Ship check (public beta, Team and Enterprise plans) that applies approval rules to GitHub pull requests. Once the file is on the default branch, automatic reviews from Code Review normally stop on a pull request unless a matching rule names the `claude/code_review` classifier. This holds for enforced policies and also in observe mode, where the check reports what the policy would decide. To keep automatic reviews, add the classifier to a rule.